The Code Modernization plugin for Claude Code requires, in its proof, that each P0 (critical) business rule be named by a test that executed and passed. A rule named only by a skipped or pending test is listed as "named, not run". A test folder that holds no code of its own is listed as tooling and gets no verdict.